Events can be read per subagent when a Claude Managed Agents (beta) session is multiagent. The API keeps one event stream for each subagent and calls these streams session threads. To discover them, send `GET /v1/sessions/{session_id}/threads`, which returns results in pages. To address one in particular, append its ID to form `/v1/sessions/{session_id}/threads/{thread_id}`, a path that places the thread beneath the session it belongs to.